Once a Claude Managed Agents (beta) agent with a `multiagent` block exists, running it takes a single session, however many subagents it delegates to. The Python client supplies `agent.id` and `env.id`, and it can enable `async_tools` and cap spending, here at $25.00, written in cents as `"2500"`. The method that accepts these values is `client.beta.sessions.create`.

```python
session = client.beta.sessions.create(
    agent=agent.id,
    environment_id=env.id,
    async_tools={"type": "enabled"},
    budget={"type": "limit",
            "max_list_cost": {"amount": "2500", "currency": "USD"}},
)
```